Within six weeks, a live event ticket marketplace had its first use case built on Claude up and running. The company was StubHub, and Anthropic's case study presents the timeline as a sign of effective collaboration between the two firms. StubHub's Timothy Addison credited the support, expertise and responsiveness of the Anthropic team for the pace, and said the work afterward became a continuous improvement loop.